**On-call runbook: new sessions return 400 while running sessions are healthy**

Use this entry for Claude Managed Agents (beta) when creating a session fails with a 400 error but sessions opened earlier keep working. One cause to rule out is a custom tool, meaning a tool your application defines and executes, whose name starts with `ant__`. An existing tool can carry that prefix even though new tools can't. Sessions that already exist are unaffected by it, and only new ones are refused.

**Step 1: inspect the session's agent.** Look at its tools as they stand after any overrides, because that is the state the refusal is based on.

**Step 2: inspect the agents it lists.** A clean top-level agent doesn't clear the session. The same 400 occurs when the tool is on an agent in the `predefined_agents` list of `subagents`, or on an agent in the `predefined_agents` list of `workflows`. When searching code, Java and PHP use `predefinedAgents`, while C# and Go use `PredefinedAgents`, `Subagents` and `Workflows`.

**Step 3: update each offending agent.** The update must send `tools` (`Tools` in C# and Go) with the `ant__` name gone, either by renaming the tool or by removing it. An agent that holds such a tool accepts no other kind of update, so an unrelated edit can't go through unless it includes this change.

**Step 4: pick a legal replacement.** A new custom tool name triggers a 400 of its own if it begins with `ant__`, begins with `mcp__`, or duplicates a built-in agent tool: `bash`, `read`, `write`, `edit`, `glob`, `grep`, `web_fetch` or `web_search`. Changing `ant__search` to `web_search` would therefore fail, and `catalog_search` would satisfy the rule.